Triggers for the "bound to a different conversation" 400 error go beyond deliberate edits to earlier turns. Claude Sonnet 5.6 returns this error by default when a thinking block sent back to the Messages API no longer follows the same system prompt, tools, and messages. Omitting an empty thinking block from the history can fail that check. A change in the tool list of an MCP server can fail it too. Such a request might still succeed on Claude Sonnet 5.5.